"Which of these wins?" reads a code-review comment on a genealogy app's Python module, which forwards every credential found in its settings to the client: a key, an access-key pair and a profile name. The beta `AnthropicAWS` client for Claude Platform on AWS settles this with a fixed order, and arguments passed at creation come first:

1. `api_key`, sent as an `Authorization: Bearer` header.
2. `aws_access_key` plus `aws_secret_key`, used for AWS Signature Version 4 (SigV4) signing.
3. `aws_profile`, used for SigV4 with that named profile.

All three outrank the `ANTHROPIC_AWS_API_KEY` environment variable, and that variable outranks the default AWS credential provider chain. In the module as written, the key is used and the other two are not. To sign with the profile, the module passes only that credential:

```python
from anthropic import AnthropicAWS

client = AnthropicAWS(aws_profile="family-tree", aws_region="us-west-2")
```